**Q: What kind of suggestions is `/validate-data` supposed to give back?**

A: The validate-data skill in Anthropic's Data Analyst plugin tells Claude to provide suggestions that are specific and actionable. It names four kinds: additional analyses that would strengthen the conclusions, caveats or limitations that should be noted, better visualizations or framings for key points, and missing context that stakeholders would want. Suggesting improvements is the seventh of eight workflow steps, just before the confidence assessment. In the report template, each numbered item under Suggested Improvements states the improvement and why it matters.